For a museum audio-guide service built with Gradle, the task ticket says only "have Claude draft the exhibit scripts, billed through AWS." The Java developer needs to know what goes in the build file and what to configure.

Claude Platform on AWS is reached from Java through `AwsBackend`, part of the beta client. The build, whether Gradle or Maven, needs two artifacts, `com.anthropic:anthropic-java` and `com.anthropic:anthropic-java-aws`, shown here at version 3.27.0:

```kotlin
implementation("com.anthropic:anthropic-java:3.27.0")
implementation("com.anthropic:anthropic-java-aws:3.27.0")
```

Configuration is done with methods on `AwsBackend`. `.apiKey()` supplies a key that is sent as an `Authorization: Bearer` header. `.awsAccessKey()` and `.awsSecretAccessKey()` together supply credentials for AWS Signature Version 4 (SigV4) signing, and `.awsProfile()` selects a named profile for the same signing. `.region()` sets the AWS region.